# CoCounsel Legal in Claude: An Introduction

CoCounsel Legal is a Thomson Reuters product, and the CoCounsel Legal connector is the Claude marketplace entry that brings it into Claude. The listing carries the subtitle "Thomson Reuters CoCounsel Legal, in Claude" and appears at `claude.com/marketplace/plugins/cocounsel-legal-connector`.

## How the listing describes the product

According to the marketplace listing, CoCounsel Legal "delivers fiduciary-grade agentic AI, built on the authority of Westlaw and the guidance of Practical Law." That sentence assigns a distinct role to each of the two named resources: Westlaw is credited with authority, and Practical Law with guidance. The phrase "fiduciary-grade" is the listing's own characterization of the product.

## Who can use it

Access depends on three conditions, and all of them must be met:

1. The user needs a CoCounsel Legal license.
2. The user must have switched to the next generation of CoCounsel.
3. The user needs a Thomson Reuters Account.

A licensed user who has not yet moved to the next generation of CoCounsel therefore does not meet the requirements, even with a Thomson Reuters Account in place.

## What it adds to Claude

The connector provides five tools, listed under these names:

- `start_cocounsel_chat`
- `ask_cocounsel`
- `upload_file`
- `list_cocounsel_files`
- `get_cocounsel_output`

Four of the five names include the word "cocounsel." The exception is `upload_file`.